**My impression is that Carlyle uses Claude just for its investing teams. Correct?**

Carlyle describes wider use than that. In a statement on Anthropic's Claude for financial services page, Carlyle called Claude "a core tool for delivering value across our firm from investing to operations to portfolio management." Investing is one of three areas it named. Carlyle also said it had adopted Claude as a key part of its AI technology stack and gave three reasons: Claude's strong coding capabilities, its agentic reasoning, and continual advances in both the underlying models and key features.